An idle session in Claude Managed Agents may simply be waiting for the client to act, so a Go tail loop inspects the reason before it exits. While the session waits, the client keeps streaming and responds to every paused tool call at the event for that call. The distinction is made on `BetaManagedAgentsSessionStatusIdleEvent`: the loop ends only when `StopReason.Type` is something other than `"requires_action"`.

```go
tail:
for stream.Next() {
    switch event := stream.Current().AsAny().(type) {
    case anthropic.BetaManagedAgentsSessionStatusIdleEvent:
        if event.StopReason.Type != "requires_action" {
            break tail
        }
    }
}
```